**How to set up the Leadfeeder plugin in Claude**

These steps take a new user from the Claude marketplace listing for the Leadfeeder plugin to a first working request.

1. **Install the plugin.** Along with its skills, it includes the Leadfeeder connector, the part that gives Claude access to your Leadfeeder data.

2. **Sign in.** Use your own Leadfeeder account.

3. **Run the readiness check.** If you are new to the plugin, type this first:

   ```
   Set up my Leadfeeder brief
   ```

   The check takes 30 seconds.

4. **Know what is being checked.** The Getting Started skill, whose identifier is `a-getting-started`, is a one-time setup and readiness check. It confirms that the account is configured, checks that ICPs (ideal customer profiles) exist, verifies that website visitors are actually being tracked, and then runs a sample.

5. **Describe what you want.** After setup, you state the task, and the listing says that Claude picks the right skill for it. Requests that the listing names include a brief on today's visitors, research on a company that visited, the right contacts to reach, and a draft of personalised outreach.

Step 4 covers things that later work relies on: a brief on today's visitors concerns tracked website visitors, and the plugin's daily brief is ranked partly by ICP fit.